**What about files that come in through Drive, Slack or connectors?**

*Our people connect Google Drive and Slack to Claude all the time. I assumed anything entering that way is screened like an upload. Is it?*

No. File checks, a beta Inference hooks feature for Claude Enterprise, review uploads that members make on claude.ai. Content that a member doesn't upload there isn't checked, or isn't always checked. That includes files Claude fetches or sends through a connector, files Claude moves from a linked computer, and text that syncs from a connected source such as Google Drive. It also includes files from Slack, Microsoft Teams, Discord or email, and meeting content. A file that the member attaches from a connector and that is stored as a file, such as an image, is covered.